**Q: My JWT library rejects Claude's identity token on our authorization server (Claude Tag, federated agent access). I only allow `typ: JWT`, which I figured was standard. What should verification accept?**

Allowing only `JWT` is too narrow. Your server must accept both `oauth-wag+jwt` and `JWT` as the token's `typ` header, and some libraries reject `oauth-wag+jwt` unless you configure them to allow it.

The issuer and key settings are the same as for a gateway. The issuer is `https://identity.anthropic.com/agents`, signing keys come from its discovery document, and ES256 is the only algorithm to accept. The discovery document is at:

```
https://identity.anthropic.com/agents/.well-known/openid-configuration
```